**Q: If an agent can kick off workflow runs, how do I find out from Terraform which agents a run's plan may work with?**

Check `items.multiagent.multiagent_20261001.workflows.enabled` in the `anthropic_beta_agents` data source of the Anthropic Terraform provider. The `workflows` setting says whether the agent can start workflow runs, and its `enabled` block has two read-only attributes. For saved agents, read `predefined_agents`, an Attributes List of the predefined agents that a run's plan can use, each resolved to a specific version. For unsaved ones, read `inline_agents`, which indicates whether a run's plan can define inline agents; those agents are not saved. The `workflows.disabled` schema, by contrast, lists no attributes.